The `references/` folder holds curated references that the Zoom plugin's cobrowse-sdk troubleshooting guide recommends when official Zoom CoBrowse SDK documentation links are stale or return 404. These references are meant to stay stable even if external URLs drift. Anyone who needs working code is pointed elsewhere by the guide: start from the official sample repos that the skill references, then adapt them to your own stack.